The in-app help for a video-editing product reaches Claude through Microsoft Foundry, while the company's tutorial site uses Google Cloud. A developer wants both to credit the help articles behind each answer and is filling in a feature sheet before starting.

Search results, the `search_result` content blocks that let Claude cite supplied documents, is a stable feature on every platform that offers it:

- Claude API
- Claude Platform on AWS
- Amazon Bedrock
- Amazon Bedrock (bedrock-runtime)
- Claude Models on Google Cloud (Anthropic managed)
- Claude Models on Google Cloud (Google managed)
- Microsoft Foundry

Both of the company's routes are covered, whichever Google Cloud variant the tutorial site uses. For the sheet's data retention row, search results is eligible for zero data retention (ZDR), with the caveat that restrictions apply to Covered Models.